Claude in Chrome relies on two safety mechanisms, as Anthropic described them when the product became generally available. The first is a safety classifier, which validates each browser action before it is performed. The second is a set of probes, separate from the classifier, that screen web content for prompt injection. One mechanism looks at what Claude is about to do, and the other looks at the content of the web.